A freelance developer has been hired to add Zoom calls to a recruiting firm's Electron desktop tool. He has installed the Zoom plugin, the partner-built Claude plugin from the anthropics/knowledge-work-plugins repository, and finds many skills in it. His question is which ones this job draws on, and whether authorization or the meeting code comes first.

The plugin's Electron Meeting Embed use case, its flow for placing Zoom meetings inside a desktop Electron application, answers with a skill chain, meaning an ordered list of the skills to use. It has two entries:

1. `meeting-sdk/electron`
2. `zoom-oauth`

So the Electron skill for Zoom's Meeting SDK is taken up first, and the OAuth skill follows it. For the recruiting tool, the developer starts with `meeting-sdk/electron` and moves to `zoom-oauth` second.